`authentication service unavailable` in the tunnel client's log asks for no change to the credentials of your Claude Enterprise MCP tunnel. The same is true of `HTTP 503 Service Unavailable`. After either message, the tunnel client retries by itself, and the right response is to wait for that retry. A new token doesn't help with these two errors.